**What day of the week does the code get checked?**

Tomasz manages releases for a hotel booking platform and keeps a calendar of recurring jobs. He wants to add a row for vulnerability checks, with a weekday, a start time and an expected duration.

Claude Security, available in beta for Enterprise plans, gives him nothing to put in those columns. After the baseline scan, which is the first deep scan of a project, there is no fixed schedule. Claude checks for new commits and scans the changes regularly, based on how risky and how complex they are. The duration isn't fixed either: the time a follow-up scan takes varies with the repository and with the actions the scanning agent takes. Tomasz should record Claude Security as continuous monitoring driven by new commits, with neither a set time slot nor a set run length.